Three teams have each asked a security analyst to sign off on a different third-party connector for Claude Code, and she wants to judge all three by the same measure. The connectors are MCP servers, which use the Model Context Protocol, Anthropic's open standard for connecting AI models with external data sources and tools. Anthropic's guide "Scaling agentic coding across your organization" advises a security-first evaluation process, meaning a thorough security assessment before any MCP server is approved. The assessment evaluates four things: data handling, API security, access controls, and vendor security posture. For consistency, the guide says to create a standardized evaluation rubric that covers code access, data transmission, and third-party dependencies. The analyst can write that rubric once and apply it to each of the three requests before approving any of them.